**Redirect URI rule: waived for invoiced organizations**

Linked billing's redirect URI rule ties an app's redirect URIs to its homepage's domain at publication, with exceptions such as `localhost`, `127.0.0.1` and `[::1]`. The rule doesn't apply to an app whose organization has invoiced billing, which means that Anthropic invoices the organization for API usage and it buys no prepaid credits. That app also publishes without domain proof, although client authentication must be in place. All of this is part of the Claude Platform OAuth beta.